**Q: If I set `instructionFiles` to `claude-md` in Claude Code, my `AGENTS.md` is ignored and only `CLAUDE.md` loads. Correct?**

Correct. `instructionFiles` is the single option of agents-md, the plugin built into Claude Code that can read `AGENTS.md` files as project instructions. With the value `claude-md`, only `CLAUDE.md` is loaded. The Claude Code engine does that loading itself, and the plugin adds nothing to the list of instruction files.

You have to choose this value, because it is not the default. The default is `claude-md-or-agents-md`, which loads `AGENTS.md` files for a project that has no instruction files of its own.